**How a scheduled agent stays signed in to Sentry**

A scheduled agent runs with no person present to log in, so it needs a credential that renews itself. The Sentry triage quickstart for Claude Managed Agents (`managed-agents/sentry` in anthropics/claude-quickstarts) keeps such a credential in an Anthropic vault, the platform's store for credentials. The credential has the type `mcp_oauth` and authenticates the agent's connection to Sentry's hosted MCP server.

The script `oauth_setup.py` produces it. It runs an OAuth authorization in the browser with PKCE, creates the credential and then validates it. The vault's ID is recorded in `claude-lock.json`. Looking up that file is one job of the shared module `managed_agents.py`, which also provides the client, loads env values and `sentry-config.json`, and streams events.

Once stored, the credential holds two values from Sentry MCP: an access token and a refresh token. Anthropic re-resolves the credential before a session connects. When the access token has expired, Anthropic exchanges the refresh token at the token endpoint recorded in the credential. The user has nothing to do for as long as this exchange keeps succeeding.

Three events can end that state. The grant may be revoked in Sentry, the upstream Sentry session behind it may lapse, or the refresh token may be rejected. In each case a person has to authenticate again. The failure shows in two places: the next run fails with `mcp_authentication_failed_error`, and the event `vault_credential.refresh_failed` is emitted to any webhook that has been registered.